Suppose a developer tries a hard task in Claude Code on the least capable model, turns the work setting as high as it goes, still gets inadequate quality, and moves up a model. Keeping max would be a mistake; the next attempt belongs at the default. A new model or newer version is likewise a prompt to retest familiar tasks at a lower setting for possible savings. The reason is that effort levels share names across models while representing different amounts of work on each.